**Reference: Tool Names Shown for the PanOS MCP Plugin**

The Claude marketplace listing for PanOS MCP, a plugin for controlling Palo Alto Networks PA-Series firewalls and Panorama with AI, shows 24 individual tool names. They are sorted below into four informal groups according to what each name refers to, and the group headings are a reading aid.

*Firewall and system status.* The list opens with four tools: `get_firewall_info`, `get_ha_status`, `get_active_sessions` and `get_system_resources`.

*Networking.* Ten tools come next. Seven of them are `get_interfaces`, `get_zones`, `get_routing_table`, `get_arp_table`, `get_vlans`, `get_dhcp_leases` and `get_dns_proxy`. The remaining three concern static routes: `get_static_routes`, `add_static_route` and `delete_static_route`.

*Rules and profiles.* Six names refer to policy rules or profiles. The three rule tools are `get_security_rules`, `get_pbf_rules` and `get_qos_rules`, and the three profile tools are `get_security_profiles`, `get_security_profile_groups` and `get_dos_profiles`.

*Objects.* The last four names form two pairs. Addresses have `get_address_objects` and `get_address_groups`, while services have `get_service_objects` and `get_service_groups`.

A naming pattern runs through the list. Of the 24 tools, 22 begin with `get_`. The two exceptions are `add_static_route` and `delete_static_route`, and both are singular, whereas the matching `get_static_routes` is plural.